**The agent says it saved everything under `/mnt/session/outputs/`. Great, but that's not my disk. How do I pull those files down with the TypeScript SDK?**

Claude Managed Agents exposes those outputs through the beta files methods. Call `client.beta.files.list` with `scope_id` set to the session's ID and `betas` set to `["managed-agents-2026-04-01"]`, then fetch each entry with `client.beta.files.download`.

```typescript
const files = await client.beta.files.list({
  scope_id: session.id,
  betas: ["managed-agents-2026-04-01"],
});
for (const f of files.data) {
  if (!f.downloadable) continue;
  const resp = await client.beta.files.download(f.id);
  const buffer = Buffer.from(await resp.arrayBuffer());
}
```

Keep the `downloadable` check, since the listing also includes any files you mounted into the session as inputs. When you write `buffer` to disk, name the file by `f.id`, because `f.filename` is untrusted. An empty list right after the session idles may be indexing lag, so retry once or twice.